# Decision Guide: Which Model for a Managed Agent?

Create Agent (`POST /v1/agents`), the beta Claude API endpoint that creates an agent in Claude Managed Agents, asks for a `model`. Four of the available models map to distinct kinds of work.

| If the agent is for | Consider |
|---|---|
| Coding, knowledge work and long-running agents that need powerful intelligence | `claude-opus-5-6` |
| Coding and agent work where an efficient model is wanted | `claude-sonnet-5-6` |
| The most ambitious work in coding, enterprise workflows and the sciences | `claude-fable-5-2` |
| High-volume, real-time tasks that call for the fastest model | `claude-haiku-5-5` |

**Other listed strings, by family.** The Opus family also offers `claude-opus-5-5`, `claude-opus-5`, `claude-opus-4-8`, `claude-opus-4-7` and `claude-opus-4-6`. The Sonnet family adds `claude-sonnet-5-5`, `claude-sonnet-5` and `claude-sonnet-4-6`. Fable adds `claude-fable-5-1` and `claude-fable-5`, and Haiku adds `claude-haiku-4-5` and `claude-haiku-4-5-20251001`.

**Strings with an end date.** Both `claude-opus-4-5` and `claude-opus-4-5-20251101` are deprecated and reach end-of-life on January 22, 2027. The recommended replacement for either is `claude-opus-5-5`.

**String or object?** Once the model is chosen, decide how to pass it. A bare string such as `"model": "claude-sonnet-5-6"` is enough when nothing else needs to be set. A `model_config` object gives additional control: its `id` field is required and holds the model string, while `effort`, `inference_geo` and `speed` are optional settings for how hard Claude works, which geographic region runs inference, and how fast output tokens are generated.

```json
{"model": {"id": "claude-sonnet-5-6", "effort": "low"}, "name": "Lint fixer"}
```